`zoomSdk.config()` is the call that initializes the Zoom Apps SDK and requests capabilities for a web app running inside the Zoom client. The zoom-apps-sdk skill, part of the partner-built Zoom plugin in the anthropics/knowledge-work-plugins repository, warns that the SDK works only inside Zoom: outside the Zoom client, `zoomSdk.config()` throws. Its rule is to always wrap the call in try/catch and fall back to a browser view:

```javascript
try { await zoomSdk.config({...}); } catch { showBrowserPreview(); }
```